`setToken` is the caching helper in the Zoom plugin's S2S (Server-to-Server) OAuth with Redis example. It stores the Zoom access token under the Redis key `access_token` with a TTL (time to live) of `expires_in - 10`, so the cached copy disappears 10 seconds ahead of the token's actual expiration.

```javascript
const setToken = async (redis, { access_token, expires_in }) => {
  // Cache with TTL (10 second buffer before actual expiration)
  await redis.setex('access_token', expires_in - 10, access_token);
};
```